**Briefing: the Meeting SDK React Native 5-Minute Preflight Runbook**

The partner-built Zoom plugin for Claude, kept in the GitHub repository anthropics/knowledge-work-plugins, helps with planning, building and debugging Zoom integrations. Among its files is a `RUNBOOK.md` stored under `partner-built/zoom-plugin/skills/meeting-sdk/react-native/` and titled "Meeting SDK React Native 5-Minute Preflight Runbook". It is intended for use before deep debugging of a Zoom Meeting SDK integration in a React Native app.

The runbook is clear about its own status. The skill's entrypoint is `SKILL.md`, while the runbook is an operational convention that is recommended and is not a required skill file. It carries a warning as well: SDK and API names can drift from one version to another, so current names should be validated against the docs or raw-docs before release.

Its eight parts come in a fixed order:

1. Confirm the integration surface.
2. Confirm required credentials.
3. Confirm lifecycle order.
4. Confirm event/state handling.
5. Confirm cleanup and upgrade posture.
6. Run quick probes.
7. Consult the fast decision tree.
8. Check the listed official docs and raw docs.

The opening check asks what kind of integration is being built. The project should be a Meeting SDK embed path for React Native and not one that uses only a REST `join_url`. Web, React Native and Electron are grouped as wrapper platforms, and the runbook notes that these require extra runtime and bridge checks.